The status of extended thinking belongs to the Claude model and does not shift from platform to platform. This legacy Messages API setting gives Claude a token budget for reasoning through `budget_tokens`. Wherever Claude Opus 4.6 or Claude Sonnet 4.6 is listed for it, the label reads deprecated. Wherever Claude Opus 4.5 or Claude Haiku 4.5 is listed, the label reads available. What does vary is the set of models that a platform lists: Microsoft Foundry hosted on Azure, for example, names Claude Haiku 4.5 alone.